**We live in Slack. To get a ping when the Sentry autofix agent opens a PR, should I give the agent a Slack tool?**

Don't. The `CLAUDE.md` of the Sentry autofix quickstart says the Claude Managed Agents session should not get a Slack tool. The notification belongs to the host, the Node server that starts sessions and answers the agent's `open_pull_request` custom tool.

Add the post in the `pr_opened` branch of `handleCustomTool` and send the pull request URL to Slack from there. The host does the posting, and the message text is written by the host as well, not by the agent. This is one of the optional extensions suggested for after the base fix loop works.